**Q: I expected a single computed value back from the Wolfram Alpha LLM API. What does the tool result given to Claude really look like?**

It is plain text divided into labeled sections, and it holds much more than one value. In the Claude Cookbook recipe "Using the Wolfram Alpha LLM API as a tool with Claude" (April 3, 2024, Anthropic Python SDK), the tool function returns the API's response text when the request succeeds. The result for the square root query begins like this:

```
Query:
"square root of 1764"

Input:
sqrt(1764)

Result:
42
```

The population and Earth–Mars queries show "Input interpretation" in place of "Input". After the core sections come extras that vary by query: unit conversions, image URLs, Wolfram Language code such as `NumberLinePlot[42]`, and a link to the Wolfram|Alpha website result for that query.